**"The prompts are good but the grading is vibes." Keep or toss?**

Keep the prompts and rebuild the grading. How much of an existing eval for a Claude app to reuse comes down to trust from two directions: an audit of its cases, runner and grader, and the app owner's own confidence in it. There are three outcomes:

- **Both trust it:** use the eval as the starting point and reuse its grading.
- **Only the inputs are trusted:** keep them and build new grading. This is your situation.
- **It isn't trusted:** treat it as one source of inputs among several, next to logs, support tickets or hand-written examples.

Run the audit before choosing, and ask where realistic new inputs could come from whichever outcome applies.